**Trading reasoning depth for speed and cost in Claude Code**

On Haiku 5.5, Sonnet 4.6 and later, Opus 4.6 and later, and Fable models, Claude Code lets you choose between deeper reasoning and faster, cheaper work. These models use adaptive reasoning, meaning the model judges at each step whether thinking is needed and how much to do. The setting that steers this is the effort level: turn it up to spend more thinking tokens on deeper reasoning, or turn it down to save time and money.